The Fable usage-credits consent prompt is a question that Claude Code can show in interactive sessions, because Fable model usage can bill to usage credits rather than a plan's included limits. It offers two answers: continue on Fable using usage credits, or switch to your default model. You can also dismiss it, and the result depends on when it appeared. If you were selecting a Fable model with `/model`, you keep your current model. If it appeared mid-session, Claude Code either ends the turn or continues it on your default model.